A penetration tester with an unpredictable client schedule has skipped past bounty events because the submission windows closed before he had free time. He would like to work on AI safety testing in the gaps between contracts. Anthropic's Model Safety Bug Bounty Program suits that rhythm, because it is an ongoing program. Once he has been accepted to the Program on HackerOne, he can submit jailbreak reports through it at any time. Acceptance comes first: he applies, Anthropic reviews applications on a rolling basis, and an accepted applicant gets an invite via HackerOne. His reports need to concern universal biological jailbreaks of Anthropic's Constitutional Classifiers, meaning techniques that reliably elicit harmful biological information across a wide range of prompts.